**Q: I assumed Anthropic's Prompt Engineering Interactive Tutorial was built on Claude 3 Opus, since that was the smartest model of the group. Was it?**

It was not. The tutorial was written to use Claude 3 Haiku, which its README described as Anthropic's "smallest, fastest, and cheapest model." The README mentioned two other models, Claude 3 Sonnet and Claude 3 Opus, and called both more intelligent than Haiku, with Opus the most intelligent. So your ranking matches the README's, but the course used Haiku. That description is dated: a notice on the repository, anthropics/prompt-eng-interactive-tutorial, says that the tutorial was written for models that have been retired and that it is no longer maintained.